**Planning case: a new server, a new host or a new tunnel?**

A team already has access to MCP tunnels on Claude Platform, a research preview that has to be requested. (Claude Enterprise documents its MCP tunnels separately.) The team runs one tunnel stack, meaning the pair of containers that attach a network to a tunnel: Anthropic's proxy for routing and cloudflared, Cloudflare's open-source connector. It provisions credentials manually. Three requests come in during one week.

**"Expose our build-status MCP server too."** The existing stack can route to it. A private MCP server behind the tunnel is an upstream (also called a routed or tunneled MCP server), and each upstream gets one subdomain under the tunnel domain. The proxy chooses among upstreams by the hostname of the request.

**"Improve availability beyond a single host."** Replicate the stack on another host. The copies still serve the same tunnel.

**"The data group wants its own tunnel."** That calls for another stack, because one stack serves one tunnel. The manual flow runs no setup component (the binary that provisions credentials under programmatic access), so someone on the team does the following for the new tunnel:

1. Copy its tunnel token from the Claude Console.
2. Generate a CA and a server certificate, with a tool such as `openssl`.
3. Register the CA in the Console.
4. Supply the token and the certificate to the new stack as secrets.

| Need | What grows |
| --- | --- |
| Another MCP server | One more subdomain |
| Availability | More replicas of the same stack |
| Another tunnel | A separate stack |